The performance-report skill in Anthropic's Marketing plugin assigns optimization levers, or things to change, to the Consideration and Conversion stages of the marketing funnel. Consideration problems show up as a high bounce rate or low time on page, and the listed levers are landing page content, page speed, content relevance and UX (user experience). Conversion problems show up as a low conversion rate, and the listed levers are the offer, CTA (call to action), form length, trust signals and page layout.